**I expected every row of the Claude API's artifact analytics to tell me the user, group and product, but my rows have none of those fields. Is something broken?**

Nothing is broken. On Get Artifact Activity (`GET /v1/organizations/analytics/artifacts`), `product`, `rbac_group_id`, `rbac_group_name` and `user_id` are optional row fields. A sample response may show all four, but `product`, `rbac_group_id` and `user_id` each appear only when your request grouped by that dimension through the `group_by[]` query parameter. The display name `rbac_group_name` accompanies `rbac_group_id` when name resolution is available. It is null if the group was deleted or its name could not be resolved, so use `rbac_group_id` as the stable key. Grouped results paginate through `next_page`, and group rows can overlap, because a user counts toward every RBAC group held during that UTC day.